`Cursor` is one of the common types in the Model Context Protocol (MCP) 2026-07-28 schema. It is defined as a plain `string`, and that string is an opaque token used to represent a cursor for pagination. The schema gives the token no fields and no internal format; the whole definition is the string type.

```typescript
type Cursor = string;
```